An interactive chart from the graphing skill in the claude-tag-data-viz plugin opens offline because four libraries are inlined into the HTML file: React, ReactDOM, react-is and Recharts, all taken from `third_party/`. The chart component that Claude writes follows two conventions, getting its data from `window.__CHART_DATA__` and rendering into the `#root` element. The self-contained page is packaged by a function in chartkit, the skill's helper kit:

```python
write_html(out, data, component_js, title, bg, font)
```